**The Unreal join/start sequence in the Zoom plugin**

The partner-built Zoom plugin in Anthropic's GitHub repository anthropics/knowledge-work-plugins is a Claude plugin for planning, building and debugging Zoom integrations. Its Meeting SDK skill includes an Unreal example called the join/start pattern. The pattern fixes the order of operations for joining or starting a Zoom meeting from an Unreal project that works through a wrapper around the SDK.

Four steps make up the sequence. The project first initializes the wrapper SDK context. Next it authenticates, using a short-lived token or signature that a backend provides. The third step triggers the join or start through the wrapper API. The fourth binds the wrapper's event callbacks, and this binding is to happen before user-interactive meeting controls.

Authentication therefore sits in the middle of the sequence, with initialization ahead of it and the join or start call after it. Two properties of the credential are part of the pattern: it comes from a backend, and it is short-lived. Either a token or a signature fits the step.

The last step carries an ordering rule of its own. Wrapper event callbacks come first and the meeting controls that a user interacts with come second, so an implementation that exposes those controls before the callbacks are bound departs from the pattern.